**The merchant agent manifest and its skills directory (anthropics/commerce-agents)**

`merchant-agent/managed-agents/merchant-agent/agent.yaml` is the manifest that defines the merchant agent, the back-office agent for a business's staff, as an Anthropic-hosted agent on the Managed Agents API (beta). It declares 5 skills, 18 merchant tools and 4 presentation tools. For the skills, the manifest references the shared `../../skills/` directory. An edit made to a skill there reaches the hosted agent at the next deploy.